"Don't tell me it's fine, show me," says the owner of a dental supply shop who distrusts reassuring summaries. The writing rules of the business-pulse skill in Anthropic's small-business plugin match her preference. Numbers lead and words follow: Claude never writes "revenue is healthy" and instead writes something like "USD 43k this month, ▲ 8% MoM", with the month-over-month change, so that the owner can judge for herself. Names and dollar amounts replace adjectives, and the skill prefers "USD 4,200 from Acme, 23 days overdue" to "some concerning receivables." Filler is also ruled out. When a section of the one-page pulse has nothing worth reporting, Claude writes "No material changes" and moves on.